`opentelemetry.sdk.trace.export` supplies `ConsoleSpanExporter` and `SimpleSpanProcessor`, the two classes used to print Anthropic Python SDK spans to the console. Three more imports complete the set. `TracerProvider` comes from `opentelemetry.sdk.trace`, `trace` comes from `opentelemetry` itself, and the `Anthropic` client class, which makes the Claude API calls, comes from `anthropic`.

```python
from anthropic import Anthropic
from opentelemetry import trace
from opentelemetry.sdk.trace import TracerProvider
from opentelemetry.sdk.trace.export import ConsoleSpanExporter, SimpleSpanProcessor
```